`WorkID`, `EnvironmentID`, `SessionID`, `EnvironmentKey` and `WorkSecret` are the fields of `environments.HandleItemOptions` that Go's `worker.HandleItem` receives for a Claude Managed Agents self-hosted work item. Below, `item` is a work item claimed by the work poller.

```go
worker.HandleItem(ctx, environments.HandleItemOptions{
	WorkID:         item.ID,
	EnvironmentID:  item.EnvironmentID,
	SessionID:      item.Data.ID,
	EnvironmentKey: environmentKey,
	WorkSecret:     item.Secret,
})
```

After a webhook, make these calls in a goroutine off `context.Background()` rather than inside the HTTP handler. Omitting `WorkSecret` causes sessions with memory stores to fail at claim time.